Newly in charge of internal tools at a furniture manufacturer, a systems analyst asks what she can learn from Terraform about how Claude is configured in the sales team's Slack workspace. The Anthropic Terraform provider's `anthropic_beta_claude_tag_slack_workspace` data source answers with two read-only blocks.

The `settings` block has six members:

- `enabled`: whether Claude is on
- `environment_id`: the environment or self-hosted runner pool
- `guest_policy`: what Claude does in a channel while a Slack guest is in it
- `instructions`: instructions for Claude
- `model`: the model Claude uses
- `reply_mode`: how Claude takes part in a channel, always null on a workspace

The `sources` block gives, for each setting, the settings level its value in `settings` comes from. She reads `settings` for the values and `sources` for their origin.